A real-estate listings team has its tunnel to Claude Enterprise running and wants the one-time installation credential out of the cluster. The developer assumes that deleting the Secret kills the credential, and that the matching line in `values.yaml` should go too.

Both assumptions are wrong for an MCP tunnel's setup token. Deleting the stored Secret comes first:

```bash
kubectl -n mcp-tunnel delete secret tunnel-setup
```

This removes only the cluster's copy and doesn't revoke the token. An Owner still has to revoke it under **Setup tokens** on the tunnel's page in claude.ai.

The install's `certificates.setupTokenSecret` value stays where it is, even though the Secret it names is gone. Later upgrades and syncs work without the Secret, so the developer makes no edit to that value.